A gateway operator named Hana limited a billing API to what she believed was the finance channel's Claude. Her logs later showed requests passing that rule that came from a different Slack channel.

In Claude Tag, the subject (the `sub` claim of the identity token used by Federated agent access) names an agent, and some agents are shared by several channels. A rule pinned to a shared agent's subject also accepts tokens from the other channels. One way this happens is a public channel shared inside an Enterprise Grid, after which sessions in other public channels shared the same way can use its agent ID.

Before pinning, Hana checks the channel's page in the console. The message "Roles that trust this sub value are open to other channels too" marks a shared subject. A subject she copies from tokens or logs can also be shared, and no such message warns her.